# Glossary of transparency log data terms

These terms describe the beta transparency log that Anthropic maintains for organizations with Access Transparency enabled. The log follows the C2SP tlog-tiles format and is read through the Compliance API.

**Leaf.** One event's entry in the log.

**Leaf index.** The integer `transparency_log_leaf_index` on events from `GET /v1/compliance/activities`. It appears on `anthropic_access` and `cmek_preserve` events that have a leaf, and on no other activity type.

**Hash tile.** The response of `GET /v1/compliance/transparency_log/tile/{level}/{index}`: SHA-256 hashes of 32 bytes each, concatenated and typed `application/octet-stream`. tlog-tiles clients build their own proofs from these.

**Entry bundle.** The response of `GET /v1/compliance/transparency_log/tile/entries/{index}`, also `application/octet-stream`. It is a run of consecutive leaf entries, and a big-endian `uint16` length precedes each one.

**Event plaintext.** What entry bundles contain: the canonical bytes of every Access Transparency event they cover. Because of it, all transparency log endpoints require the Activity Feed's scope.

**Tile address.** The path grammar taken exactly from tlog-tiles and used by both binary resources. Large trees write an index like `x001/234`.

**Partial tile.** A tile that has not filled yet, addressed with the suffix `.p/{width}`.

**Full tile.** A completed hash tile or entry bundle. Its bytes are permanent, and its header is `Cache-Control: private, max-age=604800, immutable`.

**Malformed address.** An invalid `level`, `index`, or partial-tile width. The API responds `400`.

**Out-of-range position.** A well-formed address lying beyond the current tree size. The API responds `404`.